A good Claude Design prompt covers four things. The goal is what is being built, the layout is how things should be arranged, the content is what information to display, and the audience is who will use it. One prompt that works well is "Create a dashboard showing monthly revenue with filters for region and product line." If Claude needs more information, it asks clarifying questions.